A 30-day notice period for an annual renewal illustrates an auto-renewal clause whose notice window is short. It sits among five recurring term and termination issues, together with survival clauses that in effect keep the agreement alive indefinitely, transition assistance provisions that fall short, termination for cause without a cure period, and long initial terms lacking termination for convenience. The list comes from `/review-contract`, the contract review skill in the legal plugin of Anthropic's knowledge-work-plugins repository.